The administrator of an independent small-town hospital assumes that reduced AI pricing for charities leaves out healthcare providers, and asks before dropping the idea. Claude for Nonprofits pricing does extend to certain mission-based healthcare providers. Anthropic's examples include independent Critical Access Hospitals, Rural Emergency Hospitals, Federally Qualified Health Centers and Rural Health Clinics. Because eligibility is stated for certain providers only, the administrator's first step is to check whether the hospital holds one of these designations. These providers are eligible in addition to registered 501(c)(3) organizations, their international equivalents, and K-12 public and private schools. Verification then follows the plan chosen: through the partner Goodstack for Team, or through Anthropic's nonprofit sales team for Enterprise.